An instructor preparing a class on prompt writing wants a real example of design guidance broken into labeled blocks that students can study one at a time.

The file `prompts/FRONTEND_AESTHETICS_GUIDE.md`, in Anthropic's archived repository `anthropics/riv2025-long-horizon-coding-agent-demo`, is organized that way. After a short introduction, it holds four prompt sections for Claude, each wrapped in an XML tag whose name states its subject:

```
<use_interesting_fonts> ... </use_interesting_fonts>
<use_interesting_themes> ... </use_interesting_themes>
<use_animations> ... </use_animations>
<use_creative_backgrounds> ... </use_creative_backgrounds>
```

In that order, the blocks cover typography, visual themes and color palettes, motion, and page backgrounds. The guide says each of them can be used to generate more interesting frontend outputs, so the instructor can give four groups of students one tagged block apiece.